The lifetime restart for a 5-minute entry in Claude prompt caching happens whenever a Claude API request reads that entry. The restarted lifetime is 5 minutes again. This holds even when the request doing the reading now carries `"ttl": "1h"` in its `cache_control`: an entry that was cached with a 5-minute TTL (time to live) gets its 5-minute clock restarted by the read, not a 1-hour one.